Requests from Tomás's payment client give up too early, so he asks Claude Code to raise the retry limit from three attempts to five. The job has three parts: find the file, change the number, run the tests.

With Code Mode on, an experimental Claude Code feature in which Claude writes JavaScript that makes the tool calls, a supported model such as Claude Sonnet 5.5 might do all three in one piece of code:

```javascript
const files = await $`rg -l "function retryPolicy" src`.text();
const target = files.trim().split("\n")[0];
await edit(target, "maxAttempts: 3", "maxAttempts: 5");
({ edited: target, tests: $`npm test -- retryPolicy`.nothrow() });
```

The first two lines search `src` and pick the first matching file. The third line edits that file. The last line runs the tests and returns the file's path and the test output to Claude. Tomás supplied only the prompt, and Claude Code ran the code in his session.